**Using a gcloud token for the Google Cloud call**

Kwame, a DevOps contractor, is adapting a command for a client whose Claude traffic runs through Google Cloud. The original reads a flagged message with an Anthropic key, and he wonders what should stand in its place.

On Google Cloud (Anthropic managed), the curl call to Get Review Item authenticates with a Google application-default access token. Get Review Item is the beta Compliance API endpoint that returns a message Anthropic flagged for an organization to review. The `gcloud` command prints the token, and shell substitution places it in the `Authorization` header as a bearer token:

```bash
curl https://claude.googleapis.com/v1/projects/$ANTHROPIC_GOOGLE_CLOUD_PROJECT/locations/global/claudeOrganization/invoke/v1/compliance/review/items/$ITEM_ID \
    -H 'anthropic-version: 2026-10-21' \
    -H "Authorization: Bearer $(gcloud auth application-default print-access-token)"
```

Because the command runs inline, Kwame doesn't need to paste a token into the script by hand.